**Yesterday's deploy added `task_budget`, and Claude Opus 5.6 now quits some jobs early. Should I look at effort or `max_tokens` first?**

Look at neither yet: raise the task budget first. When unexpected refusals or premature stops appear after you set a budget, increase `task_budget.total` before debugging any other parameter.

The task budget (beta on the Messages API, header `task-budgets-2026-03-13`) is the advisory token allowance for the whole agentic loop. If it is clearly too small for the work, Claude Opus 5.6 might decline the task, narrow it sharply or stop with a partial result. A Python example of a larger budget:

```python
output_config = {
    "effort": "high",
    "task_budget": {"type": "tokens", "total": 128000},
}
```